**Q: In the Anthropic Python SDK, archiving a vault is just an option on the delete call, right?**

No. Beta vaults have two separate methods, each with its own HTTP verb, path and return type. `client.beta.vaults.delete(vault_id)` sends DELETE /v1/vaults/{vault_id} and returns a `BetaManagedAgentsDeletedVault`. `client.beta.vaults.archive(vault_id)` sends POST /v1/vaults/{vault_id}/archive and returns a `BetaManagedAgentsVault`, the same type that `create`, `retrieve` and `update` return. Both methods take only the vault's ID, so you choose between deleting and archiving by picking the method.

```python
# client is your Anthropic Python SDK client

# To archive: returns BetaManagedAgentsVault
archived = client.beta.vaults.archive(vault_id)

# To delete: returns BetaManagedAgentsDeletedVault
deleted = client.beta.vaults.delete(vault_id)
```